**How can I see which names are in the TLS cert on my Compose hosts? One machine should be enough to look at, right?**

Look at every host. On a Claude Enterprise MCP tunnel installed with Docker Compose, this command prints the names in the server certificate. Run it in the install's deployment directory:

```bash
sudo openssl x509 -in data/tls.crt -noout -ext subjectAltName
```

When you correct a tunnel domain or ID and the server certificate is your own, run the command on each host and compare its output with the correct domain. This comparison comes in addition to the regular certificate check against that domain and doesn't replace it. If a check fails, renew your server certificate for the correct domain before you apply the change. Research preview tunnels need release 3.0.0 or later for this procedure.